A release manager likes the idea of handing coding tasks to an AI running on a remote machine, but he balks at placing the team's repository credentials and signing keys on that machine. Claude Code on the web, which Anthropic released on October 8, 2025, was designed around this concern. It executes each Claude Code session in an isolated sandbox in the cloud, where Claude Code has full access to its server. Anthropic designed that sandbox so that sensitive credentials, such as git credentials or signing keys, never enter it. The reasoning Anthropic gives is containment: even if the code running in the sandbox is compromised, the user is kept safe from further harm.